Argo CD installs of a Claude Enterprise MCP tunnel need preparation before a wrong domain or ID is edited. Turn off automated sync first, since it would deploy each edit right away. Also record the current `setup.skip` value and set it to `false`. Wherever Argo CD has no instructions of its own, follow the Helm ones; installs made with `kubectl apply`, including Kustomize, do the same. Research preview tunnels qualify only on release 3.0.0 or later.